Base rates for Claude Fable 5 (`claude-fable-5` on the Claude API) are $10 / MTok for input and $50 / MTok for output, where MTok means one million tokens. An output token thus costs five times as much as an input token. The Batch API applies a 50% discount to both sides, which works out to $5 per million input tokens and $25 per million output tokens for batched Claude Fable 5 requests.